Following Anthropic's Docker Compose recipe, Greg got a Claude Code self-hosted environment running in an afternoon. These environments, in public beta on Team and Enterprise plans, run cloud sessions on runners in his own network. Later he noticed that nothing bounds the container's resource use.

Both the Kubernetes and Docker Compose recipes run `--capacity 4` with no CPU or memory limits, so adding limits is his job. `--capacity` is the maximum number of sessions a runner runs at once. Above one, multiply a single session's values by that number, since that many sessions can be in the container together, idle ones included.

The suggested per-session start is 4 GiB of memory, 2 CPUs requested and a 4 CPU limit. At capacity four, in Kubernetes form, that becomes:

```yaml
resources:
  requests:
    cpu: "8"
    memory: 16Gi
  limits:
    cpu: "16"
    memory: 16Gi
```